**Q: Is there a way to work with my Klaviyo account from Claude? I keep hearing about a plugin but I'm not sure what it is for.**

Yes. Klaviyo is listed as a plugin in the Claude marketplace, where it carries the tagline "Report, strategize & create with real-time Klaviyo data". The listing describes the idea as a conversation: it says users can chat directly with Klaviyo to report, strategize and launch faster. The three verbs in the tagline set out the intended uses, namely reporting on Klaviyo data, planning strategy, and creating. The marketplace page offers an "Add to Claude" link for the Klaviyo plugin.